Basic correctness on reads and writes is one thing an inventory agent is graded on in the StockPilot workshop from Code with Claude 2026. Five tasks check it: a lookup, a list, a purchase order, lead times and an adjustment, numbered R1 to R5. A second concern, ordering the right amount in routine situations, gets two tasks of its own. Those are the reorder recommendation and the 14-day forecast, which the eval suite labels R6 and R7.